**How to connect and tune the corporate-legal plugin**

These steps apply to the Corporate Counsel Plugin (`corporate-legal`), part of Anthropic's Claude for Legal repository. Every output that it produces is a draft for attorney review.

1. **Connect a research tool first.** The plugin's README puts this ahead of the other integrations because the citation guardrails depend on it, and it names CourtListener. With no research tool connected, every citation is tagged `[verify]`, and the reviewer note above each deliverable records that sources weren't verified. The skills work either way. A research tool only shifts verification work off the user.

2. **Set up the shipped integrations.** There are three: Slack (search messages, read channels, find discussions), Google Drive (search, read and fetch documents) and Box (data room and document management). They require MCP servers, which are not bundled with the plugin and are configured in `.mcp.json` at the repo or user level.

3. **Add other data room connectors when possible.** Intralinks, Datasite and other virtual data room (VDR) connectors are not among the shipped three. They can be added to `.mcp.json` when partner URLs are available.

4. **Run the setup interview.** It writes the practice profile, the file that holds the user's configuration.

```
/corporate-legal:cold-start-interview
```

5. **Keep the profile current.** The file is `~/.claude/plugins/config/claude-for-legal/corporate-legal/CLAUDE.md`. It isn't static, and it improves as the plugin is used. Skills say when an output used a default that should be tuned. The user then has three ways to change the profile: re-run setup, edit the file directly, or tell a skill to record a new position.